**Q: I'm confused by the arrow keys in a pane my Claude Code mod draws. Sometimes Up and Down jump between buttons, and sometimes they scroll the whole thing. Which is it supposed to be?**

Both, depending on how much you draw. While the mod's pane or band has keyboard focus, Up and Down move between controls as long as the drawing fits. Once the pane or band has more rows than it can show, the same keys scroll it. Page Up, Page Down, Home, and End also scroll content that overflows.

Text fields behave differently. Inside an `Input` in the terminal, Up and Down move between the field's rows. From the field's first or last row, they move on to the control before or after it.